John Albert, an Anthropic business development rep, advises making shared Claude skills general enough to adapt to the whole team's way of working. His reasoning, given in an August 7, 2026 article, is that segments, books of accounts and workflows differ from rep to rep. For that reason Anthropic's business development team keeps its shared skills "general enough to adapt rather than scoped to one person's routine."